One constant in the config file of a meeting-agenda builder is called "days Anthropic keeps our stuff," and the developer who inherited the project can't find a single number to put there for all the Claude API capabilities in use.

The number to look for is set feature by feature, because different APIs and features have different storage needs. For features that require storage, Anthropic purges retained data on the shortest practical time to live (TTL), the span after which stored data is deleted. Anthropic also aims to give customers control over how long data is retained.

Each feature's own page documents what is held and, where a specific TTL applies, the retention duration. The fix is to drop the shared constant, read the page for every Claude API feature that the agenda builder calls, and record what it holds along with any stated duration.